**I'm mapping Create Plugin failures to statuses for our internal tooling. Does the endpoint have its own error code for a 403?**

It has one: `sandbox_egress_restricted`, which the Plugins API's Create Plugin endpoint (`POST /v1/organizations/plugins`) returns with HTTP status 403. You will find the code in `error.details.error_code` of the response body. Match on that value and not on the status alone, since the endpoint can also return the general HTTP errors that apply to any method.

For your tooling's access notes, Create Plugin accepts an Admin API key with the `write:plugins` scope. The Plugins API is limited to Claude Enterprise organizations, and neither Claude Platform (Claude Console) organizations nor organizations with HIPAA readiness enabled have it.